**Worked example: scoring Candidate 12 in the hiring-screener skill**

Anthropic's small-business plugin includes a hiring-screener skill that scores applicants against a rubric, a weighted list of job criteria. Its guidance shows one candidate written up two ways.

The faulty write-up reads:

```
Candidate 12: 5 years commercial rooftop, strong diagnostics.
Note: two-year gap 2022-2024, and the resume has several typos.
```

The gap and the typos appear nowhere in the rubric, yet both moved the ranking. The skill bars scoring unnamed factors because several are unlawful, all are noise, and the owner cannot detect them in the final number.

The correct write-up stays on the criteria:

```
Candidate 12: 5 years commercial rooftop (3), diagnostics on packaged
units (3), direct customer contact (2). Work orders and controls not
evidenced — scored as dashes.
73.3 points earned of 80 assessed weight = 92.
Evidence quoted for each.
```

The arithmetic can be reproduced: 35 + 25 + (20 × 2/3) = 73.3. A criterion with no evidence gets a dash, and under `rubric.md` its weight leaves both the points earned and the weight assessed. The two dashes carry 20 of weight, so the divisor is 80 and the score is 92.

Claude is told never to bring up the gap. If the owner raises it first, Claude is to state plainly that it cannot be scored and offer to draft an interview question about it.

Missing information is also no ground for rejection. Where an EPA 608 certification is simply unmentioned, the skill's example marks the candidate "cannot assess" and drafts a two-line question, on the reasoning that people who are bad at resumes are not bad at the job.